**I keep seeing "software factory" in Warp's description, and my guess is that it just means an agent that writes code. Have I got that right?**

That is narrower than what Warp describes. According to Warp's Claude Marketplace listing, building a software factory means orchestrating specialized agents, plural, to automate engineering workflows. Writing code is one part of it, which the listing calls implementation, but the range it gives runs "from issue triage and implementation to code review and verification." A factory in Warp can therefore cover sorting incoming issues, making the change, reviewing the code and verifying the result, with Warp as the platform on which a team builds and runs that arrangement of agents in the cloud.